A freight company has dispatchers in nine depots, and its single desktop technician, Wanjiru, has started drafting a travel schedule so that she can enter credentials for Claude Desktop on each machine by hand.

She can drop the schedule. The company runs Claude Desktop on 3P (third-party inference) with Amazon Bedrock Mantle, the Anthropic-native API surface of Amazon Bedrock, and Mantle authenticates with a bearer token. For any Mantle deployment, that token can be a long-lived one distributed in the managed configuration under the key `inferenceBedrockBearerToken`. This approach requires no per-device preparation. Wanjiru places the token, an Amazon Bedrock API key, in the managed profile and deploys the profile through MDM (device management). If the token must not be stored statically, a credential helper set with `inferenceCredentialHelper` is the alternative.